**An outdated answer about an AI model, delivered with assurance**

A user asks what a particular AI model can do today, and Claude Fable 5.1 at `low` effort answers from what it remembers. In fields that change within months, such as AI models and developer tools, that memory can be stale. Anthropic's search nudge, placed in the system prompt, tells the model to verify such names, along with any it doesn't confidently recognize, by searching. It rules out familiarity as an excuse:

```text
This holds even when you have some background on it — partial background is exactly what makes an out-of-date answer sound authoritative, so familiarity is not a reason to skip the search.
```